Claude Code did not get DoorDash co-founder and CTO Andy Fang to production on his first try. He told Boris Cherny in Anthropic's Office Hours interview that he had aimed to code actual production features without asking anyone for help, but fell short because he could not get the agent to understand how to configure his local environment correctly. He did the same thing again, probably at the beginning of 2026, and it "just worked." Fang said he then reached a point where he was shipping to production in five different languages.